**Managing Claude Desktop centrally on Macs**

To apply Claude Desktop settings across an organization's Macs with no user intervention, a Team or Enterprise administrator builds a configuration profile and sends it to the chosen machines or user groups. Jamf Pro, Kandji and Microsoft Intune are mobile device management (MDM) tools that can deploy it. The profile has to address the preference domain that the macOS app reads, which is `com.anthropic.claudefordesktop`.